**I've been assuming only `screenshot` and `zoom` results can hold pictures. After a `left_click`, am I stuck with text alone?**

You aren't. With Claude's browser use tool (`browser_toolset_20260801`), a `left_click` result can pair its acknowledgment with an `image` block, usually a screenshot captured once the action has run. Claude then sees the outcome without issuing a separate `screenshot` call. The same option applies to every member except the tab-management ones: `new_tab`, `list_tabs`, `switch_tab`, and `close_tab` each return exactly one `browser_state` block, so no image can go there.

There is an outer limit on what you attach. A member's `tool_result` accepts three content block types, namely `text`, `image`, and `browser_state`, and nothing else is permitted.